A consultant is writing a report that summarizes, for each of a client's agents, which tools' output can supply links to open. He wonders whether in-house tools and the web tools need separate handling.

In `anthropic_beta_agents`, a data source of the public beta Anthropic Terraform provider, the two cases share a top-level shape:

```
items.tools.agent_toolset_20260401.configs.web_fetch.url_sources.client_tool_results
items.tools.agent_toolset_20260401.configs.web_fetch.url_sources.server_tool_results
```

The first covers custom tools' results, and the second covers the results of `web_search` and `web_fetch`. Each has the same four read-only attributes: `all`, `except`, `none` and `only`, so his report can check the same four names in both places. For `client_tool_results`, `all` and `none` have no nested fields. `except` and `only` each hold a `tools` list, which is where he finds the individual tools that are left out or let in.